**What's the full path from a report on disk to a document block in a Claude message, using Rust?**

With the Anthropic Rust SDK (beta), the file is uploaded first and then referenced by its ID. Build an `Upload`, send it with `client.files().upload()`, and pass the returned file's `id` to `DocumentBlockParam::from_file_id()`:

```rust
let upload = Upload::from_path("report.pdf")
    .await?
    .content_type("application/pdf");

let file = client.files().upload(upload).await?;
let document = DocumentBlockParam::from_file_id(&file.id);
```

The `document` value is the block that points at the uploaded file for use in a message. The last two lines stay the same if the `Upload` was built from memory with `Upload::from_bytes()` instead of from a path.